An internal site like `wiki.example.com` sits under a public domain, so its address can leave the device: when the name has a public IP address, or when the device can't look it up, as happens with the VPN off or a name that only the organization's proxy knows. No address is sent for a name without a public domain, like `wiki.acme.corp`, or for a site that the device finds only at private IP addresses. These rules govern what the built-in browser sends for Anthropic's site safety check in Claude Desktop on third-party (3P) 20.24353.0 or later.